**Why `fable` still gave Fable 5 behind a Claude apps gateway**

A developer in a Claude apps gateway session who chose `fable` or `best` on Claude Code 2.1.257 still got Fable 5. That release, dated September 1, 2026, held both names on the older model for the time being, since a gateway lacking Fable 5.1 configuration rejects the newer one. Choosing Fable 5.1 explicitly in `/model` was the way to use it. The same version otherwise made a new model the Fable default, with 1M context, $10/$50 per million tokens, and its own cache-read rate of $0.25 per million tokens. That model is Claude Fable 5.1 (`claude-fable-5-1`).